**The model credential inside a self-hosted session**

The Amazon Bedrock or Google Cloud Agent Platform credential of a Claude Code self-hosted session has to be readable inside the session, because Claude Code runs there, and hardening can't keep it out. Shell commands Claude runs, Claude Code hooks, and stdio MCP servers inherit the session's environment and run as the same user, so they can read credential variables and files. Anyone who gets code to run in a session, including through prompt injection, can use the credential at your cost while it is valid. Give its identity nothing beyond the narrow model policy or role. Self-hosted environments are in public beta on Team and Enterprise plans.